A network administrator compares the places Claude sent files with his list of known storage servers, and he finds a wildcard entry and an address ending in ".invalid". Both come from `destination_origin` on the `claude_file_exported` activity in the Compliance API activity feed (`GET /v1/compliance/activities`).

The field holds only the scheme, host and port of the storage that received the file, such as "https://upload.example.com", and never the path or query. If the host could contain a key or token, it is replaced by the connector's listed upload host that it matched, for example "*.example.com". If that listed host could contain one too, "credential-redacted.invalid" appears instead. Scheme and port are kept in both cases. The field is set when `export_destination` is "connector" (an MCP server), unless the organization has a customer-managed key.